**There's no managed settings file on my machine and my setting sources list is empty, but my Claude Agent SDK session still seems to apply my organization's settings. Where do they come from?**

Those may be server-managed settings, which are fetched rather than read from your disk. On an eligible configuration, a Claude Agent SDK session fetches them when it authenticates with a qualifying credential. Examples are an organization OAuth login, a directly configured API key, and a `user_oauth` Anthropic profile. The value of `settingSources` (`setting_sources` in Python) has no effect on this fetch, and you can't disable server-managed settings from the SDK. An Owner in your Claude organization controls them, so a change has to come from that person.